A graduate student runs samples on an older benchtop analyzer. He checks a list of instruments with dedicated parsers, finds his machine missing, and assumes his results cannot be standardized.

He may still be able to convert them. The supported-instruments reference for the instrument-data-to-allotrope skill, in Anthropic's Bio-Research plugin, says that an instrument without a listed native parser in the allotropy library can still be converted, on one condition. The data must contain recognizable measurement fields, such as sample IDs, values, units and timestamps, that map to a technique schema in ASM, the Allotrope format the skill produces. The student should therefore open his export and confirm that it holds fields of that kind. For tabular files (CSV, Excel, TXT), the skill's flexible fallback parser does the work by mapping columns to ASM fields.